**Thumbs up/down button: what is stored and for how long**

The thumbs up/down button in consumer Claude products, such as Claude Free, Pro and Max, sends feedback to Anthropic. Submitting feedback this way causes Anthropic to store the entire related conversation in its secured back-end for up to 5 years. The stored material includes any content, custom styles or conversation preferences. Raw content from connectors such as Google Drive is left out, although it may be included when copied directly into the conversation.